**I'm on my company's Claude Enterprise plan now and want my old personal Claude account gone, with nothing carried over. I looked in the personal account's settings and can't find the option. Where is it?**

It's in your organization account. Members of a Claude Team or Enterprise organization whose personal account uses the same email address should switch to the organization account on the web or in Claude Desktop, go to Settings > Account > Close your personal account, and choose "Start fresh." Nothing moves into the organization, and the closure can't be undone.

Two exceptions apply. Close your personal account isn't shown if your organization has turned on HIPAA readiness or customer-managed encryption keys (CMEK). If you subscribed through the Apple App Store, "Start fresh" isn't offered until that plan has ended.